**Q: Let me check my mental model. In an MCP server, simple data lookups should be resources, and anything that changes something should be a tool. Is that about right?**

Yes, that matches the advice in the Node/TypeScript MCP guide in the mcp-builder skill of Anthropic's anthropics/skills repository, a guide written for projects already on v1 of the TypeScript SDK. It recommends resources, which expose data through URIs, for data access with simple URI-based parameters and for data that is relatively static or template-based. A document fetched through `file://documents/{name}` is its example. It recommends tools when operations have side effects or complex workflows. One addition to your model: the guide also points to tools for complex operations that require validation and business logic.